**Does Block let its AI agents merge code or ship to production on their own?**

No. In an interview with Anthropic published October 8, 2026, Bradley Axen, Head of AI Capabilities at Block (the company behind Square and Cash App), said some things are so critical that you need guarantees, and that Block is "not ready to let LLMs loose on our codebase." Three kinds of action always stay with people at Block: merging code into the main branch, deploying to production, and related changes such as feature flags. Agents can write the code, but these final steps are human decisions, according to Axen.